User approval is the condition for any proposed change to be applied, and the changes are first shown as diffs so they can be reviewed. This is how edits are handled by the Claude marketplace plugin that audits CLAUDE.md files and captures session learnings, which is listed under the name CLAUDE.md Management.